A shared workstation at a print shop chain turns out to be still logged in to Claude under a designer who moved to another branch. The IT script has one remedy today: delete the person and invite them again, which is heavy-handed for someone who still works there.

The Admin API for Claude Enterprise (claude.ai) separates the two actions. Ending a member's sessions everywhere while leaving them in the organization is a beta endpoint:

```
POST /v1/organizations/users/{user_id}/sign_out
```

Taking the person out of the organization is a different request, suited to someone who has actually left:

```
DELETE /v1/organizations/users/{user_id}
```

Member `POST` and `DELETE` endpoints require an Enterprise Admin API key with `write:members`. Members who hold an administrative role (`owner`, `membership_admin` or `primary_owner`) cannot be modified or removed through this API.